In Claude Desktop on third-party (3P) with an LLM gateway, this sign-in error reports a missing configuration key:

```
no credential configured for provider "gateway": set inferenceCredentialKind or one of the credential fields
```

The configuration that the app is using doesn't contain `inferenceCredentialKind: "interactive"`. The key belongs wherever Claude Desktop gets its configuration. For devices on a managed profile that doesn't set `bootstrapUrl`, add it to the profile that you push to those devices.